An architect has just become the owner of a new Claude Team plan for her small studio. Her staff want to send slide decks made in Claude to clients, and she wonders what already works and what she must switch on.

On Team and Enterprise plans, an owner decides whether users can share artifacts outside the organization, and two settings matter. On Team plans, email invitations outside the organization start on, so staff can invite a client by address (email invitations are in beta). External sharing, the setting that makes "Anyone with the link" available, starts off.

The exception depends on how the Team came to exist. If she created it by upgrading a Pro, Max or Ultra account in place, External sharing does not start off. Otherwise, it stays off until an owner turns it on.